A simplified Allotrope Simple Model (ASM) structure, without full traceability and without the `calculated-data-aggregate-document` used for derived values, is what results when an instrument file has to be parsed without allotropy's native support. To get that far, the parser matches column names fuzzily, pulls units out of headers and takes metadata from the structure of the file. That parser is Tier 2, the flexible fallback of the instrument-data-to-allotrope skill in the bio-research plugin of Anthropic's knowledge-work-plugins repository, and it is to be used only if allotropy lacks the instrument.